Which situations should turn a tile red? A developer at a ski-resort booking company asked this while building a wall display from the Compliance API's current-results endpoint for Security posture, the claude.ai page that compares Claude settings with Anthropic's recommended controls.

The value to match in `rating` is `failed`, and two situations produce it. Either the control does not meet its recommended value, or someone recorded an attestation (a person's statement about the control) of Failed, whose identifier is `control_failed`.

One case needs its own tooltip. An automatic control is one whose setting Anthropic checks itself. If that check fails while a person has attested the control as Completed (`completed`), the endpoint's response still gives `failed`. A red tile can thus belong to a control that a colleague has already marked as in place.